`/privacy-legal:pia-generation [feature]` generates a privacy impact assessment (PIA) in the Claude for Legal `privacy-legal` plugin. It starts with intake questions, then produces the PIA in the team's house format. After that it runs a policy diff, which is a policy consistency check, and finishes with a conditions list.

```
/privacy-legal:pia-generation "Location sharing feature"
```